**Guide: matching an analytics topic to a Contentsquare tool name**

The Contentsquare plugin, which can be added to Claude from the Claude marketplace on claude.com, is presented there as an "experience analytics platform for digital businesses." Its listing says that people can ask Claude natural language questions about their analytics and so quickly understand, directly from Claude, everything their users are doing and why. The listing identifies the plugin's tools by name only, so this guide pairs each topic with the tools whose names refer to it.

*If the topic is which errors rank highest,* three top-error tools carry different criteria in their names: `getTopErrorsBySessionsWithErrors`, `getTopErrorsByImpactOnGoal` and `getTopErrorsByMissedOpportunity`.

*If the topic is which pages rank highest,* there are two names to know. `getTopPagesBySessionsWithErrors` refers to pages, and `getTopPageGroupsByLostConversions` refers to page groups.

*If the topic is metrics,* the plugin includes `computeSiteMetrics` for the site and `computePageGroupMetrics` for page groups.

*If the topic is a funnel or a journey,* the matching names are `computeFunnel` and `computeJourney`.

*If the topic is impact or a comparison of pages,* the remaining two of the six compute tools apply by name: `computeImpact` and `computePageComparison`.

Two topics show up in both the compute names and the ranking names. Impact appears in `computeImpact` and in `getTopErrorsByImpactOnGoal`, and page groups appear in `computePageGroupMetrics` and in `getTopPageGroupsByLostConversions`.